Before her first session with Claude in the leadership team's closed channel, Hana, a chief of staff, wrote a long primer restating things colleagues had already taught Claude in open channels. She assumed a closed room meant starting from zero.

Some of that effort may be unnecessary. Claude Tag keeps workspace notes, which hold what it has saved while working in public channels, and a private channel benefits from them. Whatever Claude saved there is already available when Hana asks for help in the leadership channel. The flow runs in one direction only. The private channel does not add to workspace notes, so what Claude learns from the leadership discussions goes into that channel's own notes instead. Hana can skip what the workspace notes already cover and supply only the context specific to her group.